A single Claude API call from the Anthropic C# SDK can give you both HTTP details and a typed result. Make the non-streaming request through `WithRawResponse`, the prefix that exposes the status code, headers and raw body. Inspect what you need, then turn the same response into a C# object such as `Message` by awaiting its `Deserialize()` method.

```csharp
using System;
using Anthropic.Models.Messages;

// client: AnthropicClient, parameters: MessageCreateParams
var raw = await client.WithRawResponse.Messages.Create(parameters);
Console.WriteLine(raw.StatusCode);
Message message = await raw.Deserialize();
```